Key attachment under customer-managed encryption keys (CMEK) works in one direction as far as retention goes. Once a Claude Platform workspace has a key attached, you can't turn off data retention for it. A team that later wants a workspace that doesn't retain data has to take two steps: create a new workspace, then move its traffic there.